**Three outcomes of a replacement: what should each return?**

*Writing tests first. For a Python helper behind the `str_replace` command of Claude's text editor tool, which branches and return strings should I cover?*

Cover zero matches, several matches and exactly one. This helper for `str_replace_based_edit_tool` reads the file as UTF-8 and branches on `content.count(old_text)`:

```python
def safe_replace(file_path, old_text, new_text):
    """Replace text only if there's exactly one match."""
    with open(file_path, "r", encoding="utf-8") as f:
        content = f.read()

    count = content.count(old_text)
    if count == 0:
        return "Error: No match found"
    elif count > 1:
        return f"Error: Found {count} matches"
    else:
        new_content = content.replace(old_text, new_text)
        # Write ? for invalid Unicode, since an error here would leave the file empty
        with open(file_path, "w", encoding="utf-8", errors="replace") as f:
            f.write(new_content)
        return "Successfully replaced text"
```

A count of zero yields "Error: No match found". A count of two yields "Error: Found 2 matches". Only a count of one calls `content.replace`, rewrites the file and yields "Successfully replaced text", so your tests can assert that the file is unchanged in the other two branches.